# Security review notes: a tunnel-only CA on Docker Compose

**Subject:** replacing the certificate authority (CA) of a Claude Enterprise MCP tunnel whose Docker Compose `setup` service uses `--ca-dir`.

**Finding 1: eligibility and exposure.** This install originally supplied a CA and its key, which is the only case that qualifies for the "replace your own CA" procedure. The procedure leaves the CA key in the deployment, readable by anyone with access to `data/` (on Kubernetes, the namespace's Secrets). The proposal to reuse the company CA is rejected.

**Finding 2: generation.** Create a CA dedicated to this tunnel, in a new and empty directory:

```bash
(umask 077; openssl req -x509 -newkey ec -pkeyopt ec_paramgen_curve:secp384r1 \
  -pkeyopt ec_param_enc:named_curve -nodes -sha384 -days 1825 -keyout ca.key -out ca.crt \
  -config <(printf '%s\n' '[req]' prompt=no distinguished_name=dn x509_extensions=ca \
    '[dn]' 'CN=MCP Tunnel CA' '[ca]' basicConstraints=critical,CA:TRUE,pathlen:0 \
    keyUsage=critical,keyCertSign,cRLSign subjectKeyIdentifier=hash))
```

**Finding 3: the old pair.** The deploy command below overwrites the old CA's files in `data/own-ca/` before setup starts. Save the output of `sudo cat data/own-ca/ca.crt` in the secrets manager next to the old `ca.key`. Do this before the first run and never on a repeat run. Both files are retained until the old CA is revoked, since going back depends on them.

**Finding 4: deployment.** After an Owner helps add the new CA to the tunnel, run this from the deployment directory, on the first host if hosts were added. `/path/to` is the directory with the new CA.

```bash
sudo install -m 0400 -o 65532 -g 65532 /path/to/ca.crt /path/to/ca.key data/own-ca/ &&
  docker compose run --rm -T setup
```

**Finding 5: the working copy.** The new `ca.key` must leave the directory where it was generated. Move it to the secrets manager once the certificate check has passed and the proxy has reloaded or restarted.